How long data is kept, who manages the encryption keys, and where inference takes place are three questions that an organization deploying Claude to its staff can settle through specific features. Retention can be customized, the encryption keys can be managed by the customer, and inference can be limited to the US. Anthropic lists these features, namely custom data retention, customer-managed encryption keys, and US-only inference, as the data controls of Claude Enterprise.